**Q: After a reorg I have to rename a dozen Claude Enterprise groups. I expected a PATCH or PUT. What's the actual method?**

Renaming uses `POST` on the individual group. Claude Enterprise groups live at `/v1/organizations/rbac_groups` in the Admin API:

```
GET    /v1/organizations/rbac_groups                    list groups
GET    /v1/organizations/rbac_groups/{rbac_group_id}    read one group
POST   /v1/organizations/rbac_groups                    create
POST   /v1/organizations/rbac_groups/{rbac_group_id}    rename
DELETE /v1/organizations/rbac_groups/{rbac_group_id}    delete
```

The path decides what `POST` does: on the collection it creates a group, and with an `rbac_group_id` it renames that group. The `GET` endpoints return the groups along with the custom roles attached to each. Those attachments cannot be changed through the API; they are managed in claude.ai organization settings. Your Enterprise Admin API key needs `read:rbac_groups` for reads and `write:rbac_groups` for the rest.